**Busy days in our Claude Enterprise `usage_report` stop at 100 groups. Is that a reason to migrate, and are there others?**

Yes, that cap is one of five reasons. The legacy Claude Enterprise reports remain supported, but move to `/analytics/usage` and `/analytics/cost` in the Usage and Cost Analytics API (beta) when you want any of these:

- Every group in every time bucket instead of the top 100 per bucket.
- Grouping by `actor` (the identity behind a request) or `actor_type` combined with other dimensions, for both usage and cost.
- Rows ranked across the whole range by a metric that you pick, or ordered by time bucket.
- A single integration that works for Claude Console organizations too.
- Usage and cost by claude.ai project and project tag, provided your organization has access to project tags.